**If I connect Link to Claude Duet, I assume it gets to see my whole card number so it can check out. Correct?**

That assumption is mistaken, according to the Claude changelog. Its October 21, 2026 entry on paying with Link, Stripe's digital wallet, states: "Claude Duet doesn't have access to your full card or bank account numbers." The statement covers both full card numbers and full bank account numbers. For checkout, Claude Duet uses a one-time card limited to the amount that you approved in the Link mobile app or at app.link.com. The feature was announced as a beta and is available on Pro, Max, and Ultra plans in the US, with a US payment method.